**Q: I've been assuming that a smart report in Claude Enterprise goes through every conversation my team has had. Is that how it works, and what do I get back?**

That assumption is off. For a Claude Enterprise smart report, Claude reads a sample of the team's transcripts, not the full set. From that sample it sorts the work into groups called workstreams. The report then gives you the spend for each workstream, the deliverables that were produced, and the most common points of friction. The scope comes from your own choices at the start, since you pick the team, the date range, and the products to include before Claude does its reading.